**When the last top admin retires**

A parks department's IT lead retired, and his sign-in is gone. He was the only Primary Owner, the top organization role in Claude for Government, and the remaining staff worry the organization is now frozen.

It isn't. Owners and tenant administrators can keep managing users and settings in the meantime. Getting a new Primary Owner depends on billing. If the organization does not manage its own billing account, the team asks a tenant administrator to promote a replacement. If the organization does manage its own billing account, a tenant administrator can't do this, and the team contacts Anthropic to have a new Primary Owner appointed. An Owner cannot fill the gap alone, because Owners can't grant the Primary Owner role.